**Q: I keep a table of API error codes for our error handler. Which ones did the Anthropic C# SDK pick up in versions 13.21.0 through 13.24.0?**

These error codes were added in that range, all in December 2026:

- 13.21.0 (2026-12-14): `mcp_server_name_invalid`
- 13.23.0 (2026-12-18): `organization_mcp_servers_disabled`, `organization_media_urls_disabled` and `schema_compilation_rate_limit_exceeded`
- 13.24.0 (2026-12-21): `cmek_not_approved`

The last one, `cmek_not_approved`, was added specifically to message creation. Take care not to put `schema_enforcement_failed` in the same table. It also arrived in 13.24.0 and its name resembles `schema_compilation_rate_limit_exceeded`, but it was added as a stop reason and not as an error code.